The text that Claude Code prints after failing to open Claude Desktop indicates how old the installation is. `Failed to open Claude Desktop. Please try opening it manually.`, which gave no detail about the failure, came from versions earlier than v2.1.275. A closing line of `Open Claude Desktop and run /desktop again.` was used before v2.1.285. Both are earlier forms of the error now shown as `Couldn't open Claude Desktop`.